**Added the wrong key in the Claude Console, haven't attached it anywhere. Can I clear it out?**

Yes. Use **Delete encryption key** in the Claude Console. That action deletes the record Claude keeps for your customer-managed encryption key (CMEK), and it's available only while no workspace uses the key. Since you haven't attached it, you meet that condition.

Do it before anyone attaches the key. Attaching is one-way, and an archived workspace still counts as using the key, so archiving won't free the record for deletion.

Deleting the record can't be undone. It's also a different action from deleting the key itself, which lives in your key management service (KMS).